# How to set up Entra broker sign-in for Claude Desktop on 3P

This procedure makes Claude Desktop on third-party (3P), version 2.7032.0 or later, sign users in through the OS Microsoft Entra broker and send an access token to your LLM gateway.

1. **Confirm the platforms.** The broker flow runs on Web Account Manager (Windows) or Company Portal (macOS). Linux is not supported. The flow requires Microsoft Entra ID and can satisfy Conditional Access device and token-protection policies.
2. **Add the required redirect URIs** to the Entra ID application registration.
3. **Set the issuer** to the tenant's v2.0 URL, as shown below.
4. **Pick the token.** Set `bearerTokenType` to `access_token` when the gateway validates as an OAuth resource server. The token's audience must be the gateway, and Entra derives it from the scopes, so add the gateway's API scope. The default, `id_token`, has `clientId` as its audience.
5. **Decide on a fallback.** With `browserFallback` true, sign-in moves to the system browser if the broker is missing or reports a fault. Register the redirect URIs of both flows, and do not set `resource`.

```json
{
  "inferenceCredentialKind": "external-idp",
  "inferenceIdpAuthFlow": "broker",
  "inferenceIdpOidc": {
    "clientId": "<client-id>",
    "issuer": "https://login.microsoftonline.com/{tenant-id}/v2.0",
    "bearerTokenType": "access_token",
    "scopes": "api://<server-app-id>/.default",
    "browserFallback": true
  }
}
```

No `redirectPort` is set, because Entra ID accepts any loopback port and the app chooses a free one each time.

A fallback has side effects. Any refresh token the identity provider returns is then stored by the app, and the browser sign-in can be refused by a Conditional Access policy that checks the device.